"Building effective human-agent teams (beta)" is a Claude Academy resource, labeled beta, that covers the move from single-player to multiplayer AI. It explores the benefits of making that move and explains how to prepare a team for it. The resource belongs to the Claude Academy collection on human-agent teams, where it appears in the group on how those teams work.